**`tool_to_text(tool)`**

`tool_to_text` is a Python function in the Claude Cookbook recipe "Tool search with embeddings" that turns a tool definition into searchable text for embedding. It starts with a `Tool:` line and a `Description:` line. When the tool's `input_schema` has properties, it adds a `Parameters: ` line of comma-joined entries giving each parameter's name, type and description. The lines are joined with newlines.

```python
def tool_to_text(tool: dict[str, Any]) -> str:
    text_parts = [
        f"Tool: {tool['name']}",
        f"Description: {tool['description']}",
    ]
    if "input_schema" in tool and "properties" in tool["input_schema"]:
        params = tool["input_schema"]["properties"]
        param_descriptions = []
        for param_name, param_info in params.items():
            param_desc = param_info.get("description", "")
            param_type = param_info.get("type", "")
            param_descriptions.append(f"{param_name} ({param_type}): {param_desc}")
        if param_descriptions:
            text_parts.append("Parameters: " + ", ".join(param_descriptions))
    return "\n".join(text_parts)
```